**Creating, deleting and listing mention groups in a Zoom channel**

Seeing which mention groups a Zoom Team Chat channel has, and seeing who belongs to one, take the same read scope. Making a new group or deleting a group takes a different one. In the Zoom plugin's `granular-scopes.md` (anthropics/knowledge-work-plugins) the OAuth scopes are:

```
Create                  team_chat:write:mention_group
Delete                  team_chat:delete:mention_group
List groups or members  team_chat:read:mention_group
```

Every line is also offered with `:admin` added at the end.